**Where the user-facing answer arrives**

A user asked for the top 5 customers by revenue, and the reply they should see reads, in part, "Your top 5 customers generated $167,500 in total revenue". That sentence comes in a `text` block, placed right after the `code_execution_tool_result` block that reports the finished script. Earlier Claude API responses in the exchange ended with `stop_reason: "tool_use"` because code was waiting on the client, while this one ends with `"end_turn"`. It is the final response of a programmatic tool calling workflow, in which Claude calls tools from code through code execution tool version `code_execution_20260120` or later.